Year-over-year growth needs a prior year to compare against, which explains two numbers in an acquisition-target profile. Showing three years of financials means pulling four, with the oldest year serving only as the base for the growth calculation and never displayed. Revenue by segment needs two fiscal years for its growth figure, so two are retrieved. Both rules are instructions to Claude in the Corp Dev reference of the tear-sheet skill, part of the S&P Global plugin in Anthropic's financial-services repository.